# Task 1 and Task 2 of initiating-coverage compared

The first two tasks of the initiating-coverage skill, found in the equity-research plugin of Anthropic's financial-services repository on GitHub, differ in what they need and in what they return.

| | Task 1: Company Research | Task 2: Financial Modeling |
|---|---|---|
| Purpose | Research business, management, competitive position, industry and risks | Extract historical financials and build an Excel model with projections and scenarios |
| Required input | Company name or ticker symbol | Company financial data |
| Instructions file | `references/task1-company-research.md` | `references/task2-financial-modeling.md` |
| Deliverable | `[Company]_Research_Document_[Date].md` | `[Company]_Financial_Model_[Date].xlsx` |

The financial data for Task 2 can come from three places. A public company calls for the latest 10-K from SEC EDGAR. A private company calls for financial statements or available estimates. Alternatively, the user can supply historical financials that are already extracted. Task 1's research is optional business context for Task 2.

Task 1 is qualitative. Its document runs 6,000-8,000 words and contains a company overview and history, a products and services analysis, an industry overview and TAM (total addressable market) sizing. It also holds bios of 300-400 words each for 3-4 executives, a competitive analysis of 5-10 competitors, and 8-12 risks spread across 4 categories.

Both tasks share one delivery rule. The skill instructs Claude to hand over exactly one file, without completion summaries or extra documents. It also prohibits abbreviating or skipping Task 1's required sections, and simplifying the Task 2 model or omitting any of its essential tabs.